Tomasz signs in to Claude Code through the environment variable `CLAUDE_CODE_OAUTH_TOKEN`, which he sets in only one of his terminal tabs. One of his background sessions, the unattended conversations listed in agent view (a research preview), shows `Not logged in`, while interactive sessions in that tab work normally. He knows the repair involves restarting the supervisor, the service that hosts background sessions, and he is about to do it from a brand-new tab.

The tab he picks matters. For anyone who authenticates with an environment variable such as `CLAUDE_CODE_OAUTH_TOKEN`, the `claude agents` command that starts the fresh supervisor has to run from a shell where the variable is set. Tomasz goes back to his original tab and runs:

```bash
claude daemon stop --any --keep-workers
claude agents
```

He issues the second command within about a minute of the first, then runs `claude respawn <id>` and resends his message.